Upload-then-verify is a two-step flow that a write-only key cannot finish in the Claude Enterprise Plugins API. A release job can publish a new version successfully and still lack permission to fetch the plugin afterward, because write access here does not imply read access. An Enterprise Admin API key is allowed to hold more than one scope, so the job's key should carry `write:plugins` for the upload and `read:plugins` for the lookup.